The only developer on a warehouse inventory app has a bug that touches files all over the project, and a feature due on Friday. He cannot spend the day feeding an assistant one instruction after another.

Anthropic's article "Fix software bugs faster with Claude" (October 28, 2025) recommends Claude Code, its command line tool for agentic coding, for bugs that span an entire codebase. The article says that, unlike traditional coding assistants that wait for the next instruction, Claude Code autonomously works through multi-step debugging workflows. It reads error traces, analyzes code across files, runs diagnostic tests and implements fixes while the developer focuses on other tasks.

In practice, he launches it in the project with `claude` and describes the issue. By default, Claude Code requests permission before modifying files.